# Questions from a first Claude Desktop policy on Macs and Windows PCs

An IT team has never managed Claude Desktop. Its users set up their own connections in the in-app configuration window, and the team's first profile will carry one key that some installed versions are too old to recognize.

**What happens on a Windows PC with an older version?**
The machine policy (`HKLM`) would consist entirely of keys that the version does not know. Claude Desktop responds by turning off settings from the in-app configuration window, the Enterprise Admin Console, or a bootstrap server, so these users lose their connection.

**Would a second key change that?**
Yes. When the Windows policy also contains a key that the installed version recognizes, Claude Desktop simply ignores the unrecognized one.

**What happens on a Mac with an older version?**
The key is invisible to that version, and the existing settings remain.

**So is the Mac unaffected?**
No. The profile is still present on the Mac, and every Claude Desktop profile or policy alters some behaviors, including one that leaves the local configuration alone.

**Which behaviors does a profile or policy alter?**
Among others, it affects sessions in Windows Subsystem for Linux (WSL), shell commands in Code sessions, and file downloads from an SSH host or WSL. WSL sessions are refused unless machine policy sets `disableWslSessions` to `false`. Shell commands reach no host where Claude Code's sandbox can run, if the local configuration stays in place with **Allowed egress hosts** at **Not set**. An unset `remoteFileDownloads` key means `limited`.

**What should the team do first?**
It should update Claude Desktop on each device, then deploy the key.